Two tickets sit in the backlog at a company that sells kiosk software to bowling alleys: "make CA" and "make server cert". The developer connecting Claude to the lane-booking backend wonders whether both are mandatory once the team supplies its own certificates.

For an MCP tunnel in Claude Enterprise, only the first is. Using your own certificates always means that you create the certificate authority (CA), which an Owner (Owner or Primary Owner) then adds in claude.ai. The server certificate for the tunnel stack's proxy is optional. Skip it and you are on the "your own CA" option, where the stack's setup component issues and renews that certificate.

The second ticket becomes mandatory in two cases: when the CA key must stay out of the deployment, or when the team deploys with `kubectl apply` or Kustomize.